**Does scripting Enterprise Frontier Safeguards storage with the Admin API mean I skip the Console's validation of our S3 bucket?**

You skip the button but still run the check. With customer-owned storage in Enterprise Frontier Safeguards (EFS, in beta), a workspace's Sealed Safety Data is kept in a bucket in your own cloud account, and Anthropic checks an Amazon S3 bucket before a workspace uses it.

There are two ways to ask for that check. Claude Console users click **Test setup** in the **Connect storage** dialog. Admin API users send the activate request for the External Storage, which is Anthropic's record of the bucket. Either way, Anthropic examines the bucket, its key, and the roles for Sealed Safety Data. In a script, activation comes before attaching the bucket to a workspace.